**Choosing which databases and schemas Claude queries in Snowflake**

To set which Snowflake databases and schemas Claude should query from Claude Tag, an admin starts inside Snowflake. The admin scopes a read-only role to those databases and schemas and assigns it to a user created specifically for the agent. That dedicated Snowflake user, rather than a person's account, is the identity behind the Claude Tag Snowflake connector.